**Handling a failed MCP tool call in a plugin command**

Authentication problems, rate limits and validation failures are among the error types that a Claude Code plugin command may meet when it calls an MCP (Model Context Protocol) tool. The command first works out which type occurred. It then gives the user a helpful message together with suggested remediation steps, and it does not reveal internal error details. Anthropic's plugin-dev toolkit sets out this advice under "Error Responses" in the tool-usage guide of its mcp-integration skill.